A budget analyst who was moved early into a newly added Claude for Government organization sees Claude Desktop asking her to restart. She hasn't changed anything and calls the help desk to ask whether something is broken.

The prompt can be the expected result of a request her administrator made. The Claude for Government Web import, which copies a user's own conversations and projects from the retired web app, isn't always enabled in an organization that an administrator adds, and the agency asks its Anthropic representative to turn it on. When Anthropic enables the import, Claude Desktop asks anyone already in that organization to restart within the agency's restart deadline. She should restart before that deadline.